**Q: I run Claude Code under WSL with Node managed by nvm, yet `claude` seems to pick up the Node from my Windows side. I assumed nvm always wins inside Linux. What's going on?**

Under WSL, nvm does not always win. The Windows PATH leaks into WSL and overrides nvm, so `claude` ends up running the Windows Node instead of the Linux Node. Fix it by putting your Linux node at the front of PATH. Add this line to `~/.bashrc`:

```bash
export PATH="$HOME/.nvm/versions/node/$(nvm current)/bin:$PATH"
```

The order matters: the nvm `bin` directory comes before the existing `$PATH`, so the Linux node is found ahead of the Windows one when Claude Code starts.